Carrying out a task can require more than knowing what a nickname or codename stands for: it can call for a full profile, some history or wider context. Rich detail of this kind is stored for the moments when execution needs it. The memory-management skill, part of the productivity plugin in Anthropic's anthropics/knowledge-work-plugins repository, keeps it in three folders named `memory/people/`, `memory/projects/` and `memory/context/`.